**Q: I'm new to the Claude Agent SDK for TypeScript. When a session dies at launch, how can my code tell whether the sandbox, the config or my launch sequence was at fault?**

Look at `startup_failure_reason`, which names why startup failed. Three values that cover your cases were added in separate releases:

- `sandbox_required_unavailable` (0.3.314) is on the result that Claude Code writes when a required sandbox cannot run.
- `initialize_not_first` (0.3.317) is for a `--await-initialize` launch whose first stdin line is not the initialize request.
- `config_file_invalid` (0.3.318) is reported when a configuration file read at startup isn't valid JSON.

Version 0.3.325 later added `invalid_config_file` to the `config_file_invalid` result, giving the broken file's path and its backup's path as fields.